**Decoding an `srvtoolu_` error from the logs**

*This showed up from the Claude API. Cause?*

```text
`web_fetch` tool use with id `srvtoolu_01HxbWnMRmbWyMfUtJKC45rA` was found without a corresponding `web_fetch_tool_result` block
```

Look at the last user message in that request. The `srvtoolu_` prefix marks a server tool call, which Anthropic executes. Claude called `web_fetch` directly along with one of your client tools, so the fetch was waiting for your `tool_result` blocks. Your follow-up then carried something after those blocks, such as text. The API read that as the end of the assistant turn, which left the fetch without its result and produced this 400 `invalid_request_error`.

Strip the message down to the client `tool_result` blocks alone. Anything else you wanted to say belongs in a separate user message once the turn has completed.